**`MessageCreateParams` for compaction, property by property (C#, beta)**

`MessageCreateParams` from `Anthropic.Models.Beta.Messages` carries five settings in a complete compaction request to the Claude API. `Model` names `claude-opus-5-6`, `MaxTokens` is 16000, `Betas` holds the flag `compact-2026-01-12`, `ContextManagement` holds the compaction edit, and `Messages` holds the conversation. Compaction is a beta feature, so the Anthropic C# SDK sends the object through `client.Beta.Messages.Create` and returns a `BetaMessage`.

```csharp
using Anthropic.Models.Beta.Messages;

var betaParams = new MessageCreateParams
{
    Model = "claude-opus-5-6",
    MaxTokens = 16000,
    Betas = ["compact-2026-01-12"],
    ContextManagement = new BetaContextManagementConfig
    {
        Edits = [new BetaCompact20260112Edit()],
    },
    Messages = messages,
};
BetaMessage resp = await client.Beta.Messages.Create(betaParams);
```